*In re Queen's University at Kingston*, 820 F.3d 1287 (Fed. Cir. 2016), is the case that the cease-desist skill in Anthropic's claude-for-legal ip-legal plugin cites for the federal patent agent-client privilege. As the skill describes it, the privilege covers matters reasonably necessary and incident to prosecuting patents before the USPTO and does not extend outside USPTO practice. When a registered patent agent prepares a triage memo on a patent matter before the USPTO, the skill marks it privileged on this narrow basis and sends matter-specific privilege decisions to supervising counsel.